**Surely the `path` on a dropped-thinking entry is unique enough for dedup? We keep a sliding window of recent messages.**

A sliding window is exactly the case where it fails. `path` locates a block inside one particular Claude API request body. Truncating or compacting the history moves thinking blocks to new indices, so a block that the preserved-thinking check already dropped (on Sonnet 5.5+, Claude Fable 5.1 or another model with the check) reappears in `input_transformations` under a different path and gets counted again. The replay script `drop_block_probe.py` keys on the block itself, using `signature` for `thinking` and `data` for `redacted_thinking`, and still stores the path in its record. Do the same in your own counter: dedupe on the block and log the path alongside it.